A meal-kit company's first sync job only pushes the values written in its repository. When someone deletes a line of instructions for Claude from the file, the old text stays active in Slack.

With the Claude Tag API (beta, Claude Enterprise organizations only), a setting left out of a request keeps its value. A full sync compares each returned channel's stored values with the configuration, sends what differs, and clears what the configuration doesn't declare. Here the file declares `enabled` and no instructions (Python, Enterprise Admin API key in `ANTHROPIC_API_KEY`):

```python
import anthropic

client = anthropic.Anthropic()

client.beta.organization.claude_tag.slack_channels.update(
    "slch_011CZkZmRt4vNq8sHbYw2KdX",
    settings={"enabled": True, "instructions": None},
)
```

Two things are exceptions. The reply mode, which sets how Claude takes part in a channel, can't be cleared. A restricted runner pool environment is chosen by an organization owner. Review changes first, since a sync can end running sessions or let Claude answer where it didn't before.